Every time a colleague adds a tool to the team's server, Priya edits a hand-typed list of tool names in her Python app so Claude hears about it. Twice now the list has fallen out of date.

Since the server is a Model Context Protocol (MCP) server, her app can ask it for all available tools. In the Claude Academy course on Claude with Google Cloud's Vertex AI, a custom MCP client class does this with one short method:

```python
async def list_tools(self) -> list[types.Tool]:
    result = await self.session().list_tools()
    return result.tools
```

Here `self.session()` gives access to the client session, the connection to the MCP server that is part of the MCP Python SDK. The method awaits the session's built-in `list_tools` function and returns the `tools` field of the result, not the whole result object. Priya's app then sends that list to Claude.